**When Claude Code has no usable sign-in for an MCP server**

A Model Context Protocol (MCP) server, which gives an agent external tools, may ask for authorization while Claude Code has no sign-in that works for it. One remedy is to open an interactive Claude Code session on the machine where the agent will run and sign in there ahead of the run. The other is to put a token in the `headers` field of the server's configuration. The Claude Agent SDK marks a server in this condition with the status `needs-auth`, and the run proceeds without its tools.